**Which names do users type to install a marketplace plugin?**

Two fields in a Claude Code marketplace's `marketplace.json` decide what users type at install time. If the catalog's top-level `name` is `your-marketplace` and one plugin entry has the `name` `code-formatter`, the plugin is identified as `code-formatter@your-marketplace`, with the entry name first. Users pass that combined identifier to the install command:

```text
/plugin install code-formatter@your-marketplace
```